**No `tool_use` blocks in the reply, yet my background job is mid-run. Won't its result be lost if I exit?** *I've written plenty of ordinary tool loops, and "no calls" always meant done.*

With async tools on the Claude Messages API, Claude can end its turn while a call is still running. Anthropic's tutorial loop, which uses `claude-opus-5-6`, therefore doesn't exit right there. It stores the response and waits up to 30 minutes for a running call to finish:

```python
MAX_IDLE_SECONDS = 1800

if not calls:
    add_response(response.content)
    late_results = take_finished(MAX_IDLE_SECONDS)
    if not late_results:
        return
    add_results(late_results)
    continue
```

In this Python code, `take_finished` waits for background work and returns the final results, while the two `add_` helpers write to `messages`. Late results lead to another request. The loop exits when none arrive in time or when no call was running.